Model deprecations are a regular part of using Claude: Anthropic retires older models as safer and more capable ones launch. Anthropic publishes every API deprecation together with recommended replacements. Developers calling Claude through the Claude API, including those on Claude Platform on AWS (the Anthropic-operated service accessed with an AWS account), can find the list at https://platform.claude.com/docs/en/about-claude/model-deprecations.